# Troubleshooting: `organization_mcp_servers_disabled`

**Symptom.** A Messages API request that includes `mcp_servers` fails with the error code `organization_mcp_servers_disabled`. The `mcp_servers` parameter belongs to the MCP connector, the beta feature that reaches remote Model Context Protocol (MCP) servers from the Claude API without a separate MCP client.

**Cause.** An organization admin has switched off **Allow access to the MCP connector**. That setting starts out on, so the error points to a change made for your organization.

**Related symptoms.** The same setting shows up in two other places:

- Every request in a message batch that includes `mcp_servers` comes back with an `errored` result.
- Sessions in Claude Managed Agents can't use MCP servers.

**Where this can happen.** The setting exists only on the Claude API, Claude Platform on AWS, and Claude Models on Google Cloud (Anthropic managed).

**Fix 1: have the setting turned back on.** Ask an organization admin to open the **Capabilities** page of the Claude Console and enable **Allow access to the MCP connector**. If requests still fail immediately afterward, wait before investigating further, because a change can need up to an hour to apply.

**Fix 2: run your own MCP client.** The setting has no effect on MCP clients that you operate yourself. The Anthropic SDK's client-side MCP helpers convert between MCP types and Claude API types, so MCP tools stay usable through your own connection. In Python, install `anthropic[mcp]` (Python 3.10 or later) and wrap each listed tool with `async_mcp_tool(tool, mcp_client)` for `client.beta.messages.tool_runner()`. This fix isn't offered in the Rust SDK, which has no client-side MCP helpers.